**An agent that stops with room to spare**

A developer asks Claude to port 40 calculators on a home-brewing site to a new framework. Sessions end early with several calculators half converted, though plenty of context remains.

For a very long task, the prompt can encourage Claude to use its context completely:

```text
This is a very long task, so it may be beneficial to plan out your work clearly. It's
encouraged to spend your entire output context working on the task - just make sure you
don't run out of context with significant uncommitted work. Continue working
systematically until you have completed this task.
```

One condition is built in: the context must not run out while significant work is still uncommitted. The developer should also ask explicitly that Claude keep track of its progress, focus on incremental work, and efficiently complete each component (here, one calculator) before moving on to the next.